Every report that leaves Lena's marketing office looks slightly different, and she wants Claude's drafts to follow the house brand without connecting any outside service. Anthropic's guide to building skills for Claude places this need under document & asset creation: skills for consistent, high-quality output such as documents, presentations, apps, designs and code.

The guide lists the techniques she can use: embedded style guides and brand standards, template structures for consistent output, and quality checklists before finalizing. No external tools are required, because these skills use Claude's built-in capabilities. The guide's real example is the frontend-design skill, described as: "Create distinctive, production-grade frontend interfaces with high design quality. Use when building web components, pages, artifacts, posters, or applications." It also points readers to skills for docx, pptx, xlsx and ppt.